**An exception slipped past my `APIError` handler and no request was sent**

*I raised `max_tokens` a lot on a non-streaming `client.messages.create()` call. The Anthropic TypeScript SDK threw right away and my `instanceof Anthropic.APIError` branch never ran. Bug?*

That is expected. You most likely hit an `AnthropicError`, which the SDK throws when the failure is its own and not a connection problem or an error response. Refusing a long non-streaming request is one such case: with `max_tokens` above 21,333 and no `timeout` set, the SDK throws without sending anything.

The class hierarchy explains the miss. `AnthropicError` is the parent of `APIError`, so testing for the child class doesn't match it. Add handling for `AnthropicError` after your `APIError` branch. For this particular error, streaming the response is the recommended fix.